An administrator at an insurance broker is connecting Claude Desktop to Foundry. The identity team has sent him two Entra ID identifiers, one for the company's tenant and one for the client, and he needs to know where each one goes.

Claude Desktop v1.9255.0 (2026-05-26) added two string keys for them. `inferenceFoundryTenantId` holds the Entra ID tenant ID, and `inferenceFoundryClientId` holds the Entra ID client ID. Those are the MDM names, used for plist or registry deployment. In JSON, for a local file or bootstrap remote configuration, they become `tenantId` and `clientId` under `inference.credential`:

```json
{
  "inference": {
    "credential": {
      "tenantId": "<string>",
      "clientId": "<string>"
    }
  }
}
```

The choice of sign-in flow came later. Version 1.19367.0 (2026-07-07) added `inferenceFoundryAuthFlow`, with the values `device-code` and `browser`.